# Review notes: a URL pattern submission for a Claude connector

A teammate drafted these values for submitting a remote MCP server as a Claude connector. Each customer has their own address, and the authorization servers expose no `registration_endpoint`.

```text
URL option:          URL pattern
Pattern:             https://[a-z0-9-]+\.MCP\.Example\.com/mcp
Authentication type: oauth_anthropic_creds
```

**Comment 1: anchor the expression.** A URL pattern is an anchored regular expression, and Claude accepts a user's URL only if it matches. Add `^` and `$`.

**Comment 2: lowercase the host.** Claude lowercases the host of the URL that a user enters before it runs the check, so the host part of the pattern must be lowercase too. Use this:

```text
^https://[a-z0-9-]+\.mcp\.example\.com/mcp$
```

**Comment 3: this authentication type doesn't fit.** The URL option and the authentication type are separate choices, but the first limits the second. Anthropic-held client credentials (`oauth_anthropic_creds`) work with Universal URL and Multiple URLs, not with a URL pattern. The types `oauth_dcr`, `oauth_cimd` and `none` work with all three options. The type `custom_connection` works with Universal URL and URL pattern, but not with Multiple URLs.

**Comment 4: what remains.** A server without Dynamic Client Registration (DCR) can expose a `registration_endpoint`, support a Client ID Metadata Document (CIMD), or switch to `oauth_anthropic_creds`. The URL pattern rules out the last of these. For a pattern, CIMD is the first preference, and each customer's authorization server has to advertise both `"client_id_metadata_document_supported": true` and `"none"` in `token_endpoint_auth_methods_supported`. DCR is second and requires a `registration_endpoint` on every customer's server. Credentials entered at connection time come last, for servers that support neither, and each customer must then create an OAuth client for Claude themselves.

**Requested change:** use the corrected pattern and set the type to `oauth_cimd`.